After a bad upgrade, a sports-statistics site plans to restore last week's backup of its self-hosted Claude Managed Agents server. Since that backup was taken, the team paused a faulty match-recap agent and archived the recurring jobs of a former employee. The engineer on call expects those to stay off.

A restore can bring them back. These jobs are scheduled deployments, agents that the server runs at set times. Restoring a backup undoes pauses and archives made after the backup, so schedules that the team stopped during the week can begin starting sessions again.

Order matters in the recovery. The engineer restores the backup, pauses the restored schedules, and only then starts a server. That keeps the faulty recap and the former employee's jobs from firing on startup. An administrator can then archive the former employee's scheduled deployments again.